Ten questions on Evidence with a score of 6, and weak spots in hearsay exceptions and character evidence: that is the example session that the claude-for-legal law-student study-plan skill uses to show how results are logged. The day goes in `date`, the topic in `subject`, the kind of session in `type`, the question count in `n_questions`, the result in `score`, and the trouble areas in the list `weak_subtopics`. Together they form one entry of `session_history` in `study-plan.yaml`.

```yaml
session_history:
  - date: 2026-05-08
    subject: Evidence
    type: bar-prep-mbe
    n_questions: 10
    score: 6
    weak_subtopics: [hearsay-exceptions, character-evidence]
```